An investment committee workbook on a hotel or property company needs measures of size, such as the number of properties, the room count and the square footage. Alongside those go occupancy rates, Average Daily Rate (ADR), Revenue per Available Room (RevPAR), Net Operating Income (NOI), cap rates and the FF&E reserve. This is the set of key metrics named for the Real Estate/Hospitality industry in datapack-builder, a skill in the investment-banking plugin of Anthropic's financial-services repository on GitHub.